**Troubleshooting: Claude Sonnet 5 returns mostly thinking and a cut-off answer**

**Symptom.** On a long task through the Claude API, the response from Claude Sonnet 5 consists almost entirely of thinking, the answer ends early, and the response reports `stop_reason: "max_tokens"`.

**Why it occurs.** The `max_tokens` parameter caps everything the model outputs, thinking and response text combined. At `high`, `xhigh` or `max` effort (the effort parameter trades token spend against intelligence), adaptive thinking can take a large share of that budget on long tasks, leaving little for the answer.

**Things to check after a move from Claude Sonnet 4.6.**

- *No `thinking` field in the request.* Omitting it meant no thinking on Claude Sonnet 4.6, but Claude Sonnet 5 turns adaptive thinking on by default. A budget chosen for a workload that never thought needs another look.
- *A limit carried over unchanged.* The new tokenizer in Claude Sonnet 5 turns a given text into roughly 30 percent more tokens. How much more depends on the content and the shape of the workload, so an old limit might truncate an answer that used to fit.

**Fixes.** Either raise `max_tokens` or drop to `medium` effort; both resolve the truncation. When staying at `high`, `xhigh` or `max`, leave headroom for thinking and for tool calls. If the workload formerly ran with thinking off, thinking on at a lower effort level is worth trying. Passing `thinking: {type: "disabled"}` removes thinking entirely when that is what you want.